**What Remove keeps after the automatic copy**

Removing the automatic copy of earlier third-party sessions in Claude Desktop on 3P, with **Remove** under **Import history** in **Settings > Import & export**, doesn't touch everything that was copied. Scheduled tasks, live artifacts, designs, and slide decks stay. If a scheduled task in the Claude tab belonged to a project that was removed, it continues to run, now without that project's description and memory. The task's page offers an **Unlink** button.